# On-call runbook: certificate renewal day for added MCP tunnel hosts

**Scope:** a Claude Enterprise MCP tunnel on several Docker Compose hosts, where setup issued the server certificate.

**Background.** The first host is the one that was set up first and ran the setup component. Every added host serves with the first host's server certificate and certificate authority (CA), and neither setup nor scheduled renewal belongs on an added host. The first host renews about every 60 days, and the new certificate has to be copied to the others. Requests fail when a copy expires, which is why every host needs an alert on its certificate expiry date.

**Trigger.** The first host renewed its certificate, or the tunnel has a new CA.

**Procedure.** Finish one added host before you begin the next.

1. Bring over `data/tls.crt` and `data/tls.key` from the first host.
2. In the deployment directory, set owner `65532` and mode `0600` on both files:

   ```bash
   sudo chown 65532 data/tls.crt data/tls.key
   sudo chmod 0600 data/tls.crt data/tls.key
   ```
3. Delete any transfer copy of the two files.
4. Create both containers again. Don't skip this step: a proxy that is already running doesn't see a file that `mv` or `install` replaced.

**Leave alone.** Renewal touches only the two TLS files. The `data` directory keeps mode `0700` and `data/connect-token` keeps mode `0400`, both with owner and group `65532`.

**Out of scope.** If your team issues the server certificate itself, renew it on each host instead of following this procedure.